Investment and operating teams at T. Rowe Price are supported by tools that the firm's own developers create and refine. In the September 10, 2026 announcement from T. Rowe Price and Anthropic, this activity is labeled tool building and counted among the firm's three uses of Claude in its investment process. For building and improving those tools, the developers work with Claude Code.